**My Java code glues Claude's streamed text together, which works, but now I have to know why the response ended and which tools it asked for. Do I parse more event types by hand?**

No. The Anthropic Java SDK includes `MessageAccumulator`, which takes the stream's events and builds the final `Message` with its content, tool calls, stop reason and usage. Joining deltas yourself is the approach to avoid. Feed the events to the accumulator and read those values from the result:

```java
MessageAccumulator accumulator = MessageAccumulator.create();
try (StreamResponse<RawMessageStreamEvent> streamResponse = client.messages().createStreaming(params)) {
    streamResponse.stream().forEach(accumulator::accumulate);
}
Message message = accumulator.message();
```

`stopReason()` tells you why the response ended. `accumulator.message()` throws unless the stream was read to its end, and streams from `client.beta().messages()` need `BetaMessageAccumulator` instead.